A telecom operator's deployment pipeline pushes Claude's Slack configuration and aborts on any server error. An engineer proposes wrapping every call in an endless retry loop.

The Claude Tag API (beta, Claude Enterprise organizations only) calls for a more selective approach. A `503` is usually temporary, and a `500` is an internal error that gets the same handling. For most calls, resend the request unchanged, use exponential backoff so that waits grow between attempts, and cap the number of retries.

Two kinds of request are excluded from plain resending: one that creates a Claude Tag Bundle, and one for a Bundle's repositories or plugins. After a `503` on repositories or plugins, read the list again to see what was stored, and retry with backoff only if the change is still needed.